# Comparing security checks around Claude Code, stage by stage

Defense in depth means stacking several checks so that one can catch what another misses. With Claude Code, a typical stack has five tools, and each answers a different question.

**While Claude is writing: the security-guidance plugin.** It finds common vulnerabilities in the code Claude produces at the earliest point, while that code is still in the editor, and Claude fixes them in the same session. It offers no guarantee, and later checks are still needed.

**When you ask for a quick pass: `/security-review`.** This command makes a single, one-time security pass. Its scope is limited to the changes on your current branch.

**When you ask for a deep scan: the Claude Security plugin.** Multiple agents scan a repository or a diff for vulnerabilities, and the findings and patches are independently reviewed.

**When a pull request opens: Code Review.** On Team and Enterprise plans, it runs a multi-agent review of correctness and security with the full codebase as context.

**In CI: your own static analysis and dependency scanners.** They handle language-specific rules, supply-chain checks and policy enforcement, none of which the security-guidance plugin attempts.

**What about code that already exists?** A repository you inherited is not a change Claude is writing, and most of it is not among your branch's changes either. Two routes fit that case. You can ask Claude in a session to review a particular file or directory for vulnerabilities, or you can run the Claude Security plugin over the whole repository for a deeper multi-agent scan. Both routes read source code in your checkout. Neither examines a running site or a deployed service.